Back from two weeks of leave, an operations lead named Ingrid finds that her engineering firm's Centralized Management setup is not where she left it. Nobody can say whether it was called off, finished, or pushed through for the organizations that had not yet approved.

The history is in the activity feed of the Claude Compliance API. The type `parent_organization_centralized_management_setup_updated` is recorded when a parent organization's Centralized Management setup changes: it was started or abandoned, its proposed administrators changed, its remaining organizations were force approved, or it completed. The `parent_organization_id` field names the parent organization whose setup changed.

Ingrid filters the feed to that type:

```
GET /v1/compliance/activities?activity_types[]=parent_organization_centralized_management_setup_updated
```

Each event's `action` field tells her how the setup changed. The `activity_types[]` filter cannot be combined with `exclude_activity_types[]` in the same request.